**Seeing the most recent profiles in an organization**

Priya has just taken over backend work at a tutoring startup that builds on the Claude API. Her predecessor tracked the organization's user profiles in a spreadsheet that nobody has updated for months, and she wants to see what exists today, starting with the latest additions.

The List User Profiles endpoint, `GET /v1/user_profiles`, answers this directly. It belongs to the beta part of the Claude API reference, and it lists the user profiles in her organization. With no sorting parameters, the newest profiles come first, which is the order Priya wants.

```bash
curl https://api.anthropic.com/v1/user_profiles \
    -H 'anthropic-version: 2026-10-21' \
    -H "Authorization: Bearer $ANTHROPIC_API_KEY"
```

The profiles arrive in the response's `data` array, up to 20 by default. A non-null `next_page` cursor tells her that the listing continues on another page.